**Q: We're picking between two designs for a Go service on the Claude API: retrieve passages up front, or let a tool fetch them mid-conversation. Does one of those rule out cited search results?**

Neither does. The Claude API accepts `search_result` blocks, which carry text that your application retrieved, in two places. The first is directly in a user message, which suits retrieving before the call. The second is inside a tool result, which suits retrieving when a tool runs.

In the Anthropic Go SDK the block is `anthropic.SearchResultBlockParam`, and the cited text comes back on the `Citations` field of each `TextBlock` in the response. Choose the placement by when your retrieval happens: before the request, use the user message; in response to a tool call, return the blocks in the tool result.